**We keep our opportunities sorted by folder and tag in Masnet. Am I right that the Claude plugin can pull up tenders that way, or the ones about to close?**

You are right. The Masnet plugin for Claude has a skill named `masnet-licitaciones` whose job is to search, review and evaluate Mercado Público tenders (licitaciones) in Masnet. It is meant for when a person asks about tenders or opportunities, and its description gives examples that match your case: those closing soon, and those in a folder or under a tag. Reading what a tender's documents require is covered by a separate skill in the same plugin, `masnet-bases-y-kim`.